**`proposal_approval_mode` in OpenShell**

`proposal_approval_mode` is the NVIDIA OpenShell setting that controls auto-approval of policy proposals, the requests an agent submits for new network access. Auto-approval is opt-in, and with no setting the mode is `"manual"`. According to the OpenShell v0.1.2 policy advisor guide, reviewers can set it at two scopes:

```
openshell settings set --global proposal_approval_mode auto
openshell settings set <name> proposal_approval_mode auto
```

The first command works at gateway scope and applies fleet-wide. The second works at sandbox scope. When both are set, the gateway scope wins.